The `diagnostics` request object is what causes the Claude API to store a fingerprint for cache diagnostics, the Messages API feature that explains prompt cache misses. Requests without the object get no fingerprint. A stored fingerprint is made up solely of cryptographic hashes and token-count estimates, and its key is the response `id`. Its scope is the developer's organization and workspace. It expires after a short period and serves no purpose other than the diagnostic comparison.